**Q: My package alerts from the Claude Agent SDK email agent demo never show a tracking number. Is the regex failing?**

The regex isn't what keeps it out. The Package Tracking Watcher listener (TypeScript) computes the number with `extractTrackingNumber(email.body)`, but the example handler never puts it in the notification. The helper tries three patterns in order and returns the first match or `null`:

```typescript
function extractTrackingNumber(body: string): string | null {
  const patterns = [
    /\b[0-9]{10,}\b/,           // Generic long number
    /\b1Z[A-Z0-9]{16}\b/,       // UPS
    /\b[0-9]{12,22}\b/          // FedEx
  ];

  for (const pattern of patterns) {
    const match = body.match(pattern);
    if (match) return match[0];
  }

  return null;
}
```

To see the value, add the handler's `trackingNumber` variable to the string passed to `context.notify`. The generic pattern runs first, so any standalone run of ten or more digits is returned ahead of a UPS number.